A lawyer taking over a colleague's case wants to know when the file was opened, what prompted it and what has happened since.

In the litigation-legal plugin from Anthropic's claude-for-legal repository, the `matter-workspace` skill gives each matter a `history.md` file, an append-only event log with the most recent entry at the top. He reads the latest events first and finds the origin at the bottom, since the skill seeds the log with a dated opening entry:

```markdown
## [YYYY-MM-DD] — Matter opened

Intake completed. Slug: `[slug]`. Status: active.
```

The slug is the matter's short name. Below those lines the entry holds any initial context worth preserving beyond `matter.md`, the file of parties and key facts. The skill's example is "Opened in response to inbound MSA draft from [counterparty]."